**Claude for Government: general availability**

Claude for Government became generally available according to an Anthropic article dated September 30, 2026. The same article covered two further products, Claude Code CLI and Claude for Microsoft 365, and said that both were also now available. Those two had a different status from Claude for Government itself, since they were offered in early access.